To find out whether an agent activates an Agent Skill at the right times, an author needs test material covering both outcomes. The suggested collection holds roughly 20 prompts written the way real users would write them. Between 8 and 10 are marked as cases where the skill ought to trigger, and another 8 to 10 as cases where it ought not to. These labeled prompts are known as eval queries.